**Q: In k12-check-for-understanding's Gate A, if none of the choices can be defended as correct, that has to mean the answer key is wrong, doesn't it?**

Not necessarily. Gate A, the check for exactly one defensible answer in this skill from Anthropic's anthropics/k12-teacher-skills repository, gives two explanations when no choice survives. One is yours: the key is wrong and the item needs reworking. The other is that a figure isn't described. If the correct choice can't be determined from the stem (the question text), the choices and the figure's `<title>`/`<desc>`, then a student who can't see the picture can't determine it either. In that case the skill tells Claude to give the figure its missing text and rerun the gate.